A file holding each request and response from one apply is a useful thing to have when a Terraform run against Claude Platform goes wrong. With the Anthropic Terraform provider, `anthropics/anthropic`, you produce that file by setting one environment variable on the apply and directing the log to `provider.log`. Redaction doesn't catch every secret, so go through the result yourself before a colleague or anyone else receives it. The variable is `TF_LOG_PROVIDER`, set to `DEBUG`:

```bash
TF_LOG_PROVIDER=DEBUG terraform apply 2> provider.log
```